**Q: My understanding is that the dollar amounts in the TRES contacts workbook are stored as real numbers rather than text with a dollar sign. Is that correct?**

Yes. The formatting guidelines of the `tres-export-3rd-party-contacts` skill, from the TRES Finance plugin for Claude Code, call for USD columns to be numbers styled through Excel number formatting, with no $ prefix inside the cells. The guidelines also say to bold the header row on all tabs and to auto-fit column widths for readability. The "Contacts" tab, which is the import-ready list of unidentified addresses, should be the first and active sheet when the file opens, since it is the one the user works in.